**Q: My understanding is that tightening an outcome rubric in Claude Managed Agents leaves the agent's version alone, while editing the prompt bumps it. Have I got that right?**

Yes. An agent in Claude Managed Agents is a reusable, versioned configuration that includes the model, system prompt and tools. Changing the prompt or the tools is an agent update, and an update creates a new agent version. Sharpening the rubric for an outcome, the self-grading stop condition, takes only an edit and a fresh kickoff, with no agent version bump. The design notes for the launch-your-agent skill, in `cma-primitives.md`, cite this split when describing iteration as "cheap & version-safe."